**Q: In the Verification Portal, which org do I pick to add our employee organization to EFS?**

My instinct is the employee one, since that's what I'm adding.

**A:** Pick the other one. In the Verification Portal (https://portal.anthropic.com), select the organization that carries your customers' traffic. Under **Programs**, find the **Enterprise Frontier Safeguards** card and follow its setup steps to create an internal organization for staff use of Claude or to link an existing one.

Opening the portal with an internal organization that isn't linked yet can block the link. You also need admin rights on the customer-traffic organization and every organization you link to it. EFS is in beta, and the link can't be undone once made.